**Q: Checking something: in the product-legal plugin's escalation template, a regulator's inquiry about a launch goes straight to the general counsel, right?**

Right. The Escalation table in the practice profile template, written by the cold-start-interview skill of the product-legal plugin in Anthropic's claude-for-legal repository, sends a regulatory inquiry tied to a launch to the GC (general counsel) immediately.

Two other triggers appear in the table. A pattern from "usually blocks", the risk calibration table of issues that normally stop a launch at the company, escalates to the GC. A novel issue that isn't in the calibration table goes first to the product counsel, and then to the GC if it remains unclear. The table's columns are Trigger, Escalates to and Via.